When a teammate with edit access can't add a cost code to a Claude project, one possible cause is that tagging on that project is reserved for its creator. Two related gaps apply to the same projects: the Admin API can't yet set their tags, and organizations that require trusted devices can't yet tag them. All three limits describe how Claude Enterprise project tags (beta), the codes used for spend reporting, behave on the new version of projects, which is itself in beta.